When the task is to retrieve a patient's clinical data and notes from a hospital system and extract structured findings, the Claude for Healthcare plugin uses its fhir skill. That skill connects to FHIR R4 servers from Epic, Oracle Health/Cerner, MEDITECH or athenahealth, or to any SMART-on-FHIR endpoint. Building healthcare endpoints calls for something else, a FHIR API development guide, and the plugin supplies that as fhir-developer.